What if Claude needs to reach a service that uses HTTP Basic authentication but has no password to go with the username? A Claude Tag Bundle can hold that, since the required `password` field accepts an empty string. The `username` field is required as well, and it is where some services take their API key. Both values are secret. The credential type is `basic`, added through the Claude Tag API, a beta limited to Claude Enterprise organizations.